The `/doc` command belongs to the Accessfy Accessibility Checker – WCAG 2.2 plugin in the Claude marketplace. It takes a Word (.docx) or PDF document and checks it for accessibility problems with Accessfy. The listing also says that the command repairs Word files; it names only Word, and not PDF, as the format that is repaired.

```
/doc
```